An analyst named Bao wants to load a migration's time and token figures into a spreadsheet without cleaning up free-form notes.

The Claude Code Migration Kit's `prompts/04-translation-kickoff.md` tells Claude to append one timestamped line for the step to `migration/cost-log.tsv`. If the file is absent, Claude creates it with this header, where `\t` is a tab:

```
step\ttimestamp\twall_clock_min\ttokens\tsubagents\tmodel
```

Rows are plain tab-separated values with no `key=` prefixes. Real values go in where available, and `unknown` goes in where they are not. The prompt gives this as a valid row:

```
3	2026-06-11T14:02Z	21	2035336	35	claude-sonnet-4-6
```

Read against the header, that is step 3, 21 wall-clock minutes, 2035336 tokens, 35 subagents and the model `claude-sonnet-4-6`. The step number and values vary, but the format doesn't, so Bao can expect the same six columns in every row.